**Nine inventory mistakes and where they are listed**

A missed sale, or a shelf left untouched for two years, is how an inventory error eventually shows itself, which makes such errors slow and expensive. That is the reasoning given at the top of a list of nine mistakes, each explained and then illustrated once badly and once well. The list is `reference/gotchas.md`, part of the inventory-planner skill that Anthropic ships in its small-business plugin in the anthropics/knowledge-work-plugins repository on GitHub.